**Q: I'm trying to decide between a workflow and an agent for my project. Does Claude Academy's "Claude on Google Cloud" course compare the two?**

Yes, in its last topic module, "Agents and workflows", which has a lesson titled "Workflows vs agents". The lessons leading up to it cover three kinds of workflow: parallelization workflows, chaining workflows and routing workflows. Two lessons follow those, "Agents and tools" and "Environment inspection". The comparison lesson comes last, followed by the "Quiz on agents and workflows". Once that module is done, the course moves to its Final assessment.